**I've always assumed Claude does better when I phrase my request as a question, since it's a conversation. Is that right?**

The advice in the Claude Academy course "Claude with Amazon Bedrock" points the other way. One of its two principles for a prompt's first line is being "direct", which concerns how you structure the request. It has two rules: use instructions rather than questions, and start with a direct action verb such as "Write," "Create," or "Generate."

So instead of opening with "What should this person eat?", open with a command: "Generate a one-day meal plan for an athlete that meets their dietary restrictions." The first word already tells Claude which action to take.